**`tool_choice` type `tool` gives a 400 on Claude Opus 5.5. Will switching to `any` get around it?**

No, `any` fails the same way. At its release on September 22, 2026, Claude Opus 5.5 (`claude-opus-5-5`) returned a 400 error for both `tool_choice` types that force tool use, `any` and `tool`. Claude Fable 5.1 has the same restriction, so swapping to that model won't help. Set the type to `auto`:

```json
"tool_choice": {"type": "auto"}
```

Pair it with strict tool use, the feature that guarantees tool inputs conform to the tool's schema.